**Did etoro's AI-built rebrand cut out the marketers and leave compliance to a legal check at the end?**

Neither happened, by the account in Anthropic's case study. In etoro's "Know better" rebrand, done with Claude and Claude Design, compliance became part of how the work was made instead of a final legal pass. On staffing, CEO Yoni Assia said, "AI didn't replace anyone. It gave etoro's marketing team better tools." The company had a stated reason for using AI on its brand at all: in etoro's view, selling an AI-first product only works if the company uses AI on its own work too.